When capacity gets tight, the order-taking assistant of a pizza franchise simply retries the first-party Claude API after a pause, and customers wait. The developer considers adding a second route to Claude but suspects that every route draws on the same supply.

That is not so for Claude Platform on AWS. Its capacity pool is separate from the first-party Claude API's and also from Amazon Bedrock's. Running workloads on more than one of these platforms, with failover between them, is allowed.

The developer can keep the direct API as the primary and send requests to `aws-external-anthropic.{region}.api.aws` as the fallback. That endpoint exposes the Claude API (`/v1/{endpoint}`), typically with same-day features, subject to some feature limitations. It needs its own authentication, either AWS IAM (SigV4) or a Claude Platform on AWS API key.